**How the srt profile grant handles objects the user may not change**

The Windows (alpha) profile read grant of Anthropic Sandbox Runtime (srt) works around objects that the user may not change. Examples are directories the user does not own, such as the Windows Installer cache, and directories locked down so far that their own owner is denied reading. None of them makes the grant fail or leaves it incomplete. The grant says what it did in its result, on the command line, and in `srt-win profile status` or `getWindowsProfileReadStatus()`.